**Required** is the plugin availability value in a Claude Team or Enterprise organization that keeps a plugin installed and always on, so that members can't turn it off or remove it. Its effect extends to Claude Code under one condition: in Claude Code sessions that sync the member's account plugins, the required plugin stays on as well. Owners set the value in **Organization settings**.